The instrument-data-to-allotrope skill, from Anthropic's bio-research plugin, flags two mistakes in how measurements get organized in Allotrope Simple Model (ASM) output. One is placing all measurements in a single document; according to the skill, they should be grouped by well or sample location. The other is missing procedure metadata, and the correct approach it gives is to extract all device settings per measurement.